**Which headers can accompany a batch deletion?**

A developer writing a request to delete a finished Message Batch through the Claude API has two endpoint headers to consider, and neither is marked as required. Both carry strings. One holds a version value, such as `2026-10-21`, and the other holds a workspace ID. For the Delete a Message Batch endpoint (`DELETE /v1/messages/batches/{message_batch_id}`), the version header is named `anthropic-version` and the workspace header is named `anthropic-workspace-id`.